**Disabling feature-flag fetching on Claude Code v2.1.124 through v2.1.318**

On a Claude Code version between v2.1.124 and v2.1.318, setting `CLAUDE_CODE_DISABLE_FEATURE_FLAGS` does not turn off feature-flag fetching, since support for that name begins at v2.1.319. Those releases recognize just the variable's earlier name, `DISABLE_GROWTHBOOK`. Later releases continue to accept it. Under either name, features that need feature-flag fetching, such as Remote Control, become unavailable.

```powershell
$env:DISABLE_GROWTHBOOK = "1"
claude
```